**Why is a Claude Code session waiting?**

When a Claude Code session is held up by an approval, its JSON entry says `permission prompt`. When Claude has asked a question, or an MCP server has requested input, the entry says `input needed`. The remaining possibilities are `sandbox request`, `worker request` and `dialog open`. All five are values of the `waitingFor` field, which shows up in entries whose `status` equals `waiting`.

```bash
claude agents --json
```

That command prints the entries and comes with agent view, a research preview feature.